# Design Note: Moving Memory-Backed Sessions from Cloud to Self-Hosted

This note compares how memory stores in Claude Managed Agents (public beta) behave on cloud sandboxes and on `self_hosted` environments. A memory store is a persistent set of text files attached to a session.

**What carries over.** Session creation code lists stores in `resources[]` in both cases. The path is also identical, `/mnt/memory/<store-name>/`, and the agent uses `bash`, `read`, `write`, `edit`, `glob` and `grep` on it, with no memory-specific tools.

**What differs.**

| Aspect | Cloud sandbox | Self-hosted sandbox |
| --- | --- | --- |
| Directory | FUSE mount | Downloaded copy, reconciled on an interval |
| `access: "read_only"` | Filesystem-level enforcement | Enforced by the worker's `write`/`edit` tools and the upload path |
| Resource types | `memory_store` beside `file` and `github_repository` | `memory_store` only |

Three design consequences follow for self-hosted sessions. A handoff between sessions has to allow for sync, since one session's writes reach others only after it. An edit that conflicts with the store is resolved in the store's favor. A read-only attachment does not freeze the local files, because `bash` is still able to modify them.

**Worker choice.** The deployment must run the SDK's `EnvironmentWorker`, offered in Python, TypeScript and Go, which performs the download and reconciliation. A deployment built on the `ant` CLI worker gets no mounted stores.

**Platform limits.** The feature is unavailable for self-hosted environments on Claude Platform on AWS and for those on Claude Models on Google Cloud (Anthropic managed). A migration to either target cannot keep memory stores on self-hosted sandboxes.